A university's endpoint engineer is reviewing six managed MCP server entries for Claude Desktop, all with **OAuth** set to **Bring your own client**. Some name the issuer of their sign-in tokens and some don't, and she wants to know which blanks are mistakes.

The field in question is **Authorization server**, and three rules decide:

- It is required when the entry uses **Client secret**, **Client secret helper script**, or **Auto-connect with your identity provider**.
- It is required as a single entry with **Omit resource parameter** or **Auto-connect**, unless **Tenant ID** is set, or both **Authorization URL** and **Token URL** are set.
- It is optional in every other case, where it pins sign-in to a known issuer.

With a secret, Claude Desktop sends that secret only to the token endpoint of the issuer named there. Her entries that have only a **Client ID** can stay blank.